"Compliance Access Key" and "Analytics API key" are alternative names for an Enterprise Admin API key, the credential for managing a Claude Enterprise organization. The scopes on the key decide which name applies. A Compliance Access Key holds Compliance API scopes and nothing else, while an Analytics API key holds the single scope `read:analytics`. Both are created the same way as any other Enterprise Admin API key.